**If I overwrite the policy on an existing KMS key with the standard Claude CMEK policy, is there anything to watch for?**

One case needs care. Replacing the key policy is the supported way to use a key you already have in AWS KMS for customer-managed encryption keys (CMEK) on Claude Platform or Claude Enterprise, so a new key isn't required.

The standard policy has three statements: `AccountRootAdmin`, `AllowAnthropicCMEKCrypto` and `AllowAnthropicCMEKDescribe`. If the key already protects Claude data, those three aren't the whole replacement policy, and you need to add one more statement. Find out whether the key already protects Claude data before you change its policy.